Sample detection rules for Security posture, published by Anthropic for Claude Platform, raise alerts when an organization's Security posture changes. They run inside a security information and event management (SIEM) system and read the activities that the Compliance API Activity Feed records. Two things must already be in place: the Compliance API has to be enabled for the organization, and the SIEM has to be storing the feed's Security posture activities. The rules take that storage as given.